**A note to a teammate starting on our Bun and Deno tools**

Our command-line tools call Claude with the Anthropic TypeScript SDK, which supports Bun 1.0 or later and Deno v1.28.0 or higher. Here is what to know about the networking layer.

The SDK expects a global `fetch` function to be defined unless you give it another one. There are two ways to swap it. You can polyfill the global, or you can hand the function to the client (`my-fetch` is a placeholder):

```typescript
import fetch from "my-fetch";

globalThis.fetch = fetch; // option one: polyfill the global

const client = new Anthropic({ fetch }); // option two: pass it to the client
```

A proxy doesn't call for either of these. It is set through `fetchOptions`, which customizes `fetch` options without overriding the function. You can set `fetchOptions` on the client or on an individual request, and the request's version takes precedence. The proxy key depends on the runtime, so don't copy it from one tool to the other.

In the Bun tool, the URL goes in directly as a string:

```typescript
const client = new Anthropic({
  fetchOptions: {
    proxy: "http://localhost:8888"
  }
});
```

In the Deno tool there is an extra step. Create an HTTP client with `Deno.createHttpClient`, where `proxy` is an object with a `url` field, and pass that client as `fetchOptions.client`:

```typescript
import Anthropic from "npm:@anthropic-ai/sdk";

const httpClient = Deno.createHttpClient({ proxy: { url: "http://localhost:8888" } });
const client = new Anthropic({
  fetchOptions: {
    client: httpClient
  }
});
```

Notice that the Deno import path is `npm:@anthropic-ai/sdk`.